**My prompt cache keeps getting rebuilt. Can my Claude Code status line tell me why?**

It can show Claude Code's best diagnosis. The status line is a bar at the bottom of Claude Code that runs your script and passes it session data as JSON on stdin. Inside the `prompt_cache` object, `last_miss_cause` reports what Claude Code identified as the likely cause of the most recent cache miss, meaning a request that re-processed content the cache already held. Read it as a likely cause and not a certain one. The field requires Claude Code v2.1.260 or later, which is newer than the v2.1.251 minimum for the `prompt_cache` object itself.

```bash
#!/bin/bash
input=$(cat)
echo "$input" | jq -r '.prompt_cache.last_miss_cause.causes[0] // empty'
```